**Q: We'd like our Zoom integration to show the meeting templates that exist and to turn a meeting we already have into a new template. What should we request in OAuth?**

Two granular scopes are involved, as listed in the granular OAuth scopes reference of the partner-built Zoom plugin in anthropics/knowledge-work-plugins. "List meeting templates" uses `meeting:read:list_templates`. "Create a meeting template from an existing meeting" uses `meeting:write:template`. Either one can also carry an `:admin` or `:master` suffix, so the complete list is:

```
meeting:read:list_templates
meeting:read:list_templates:admin
meeting:read:list_templates:master
meeting:write:template
meeting:write:template:admin
meeting:write:template:master
```

The listing scope has the plural resource `list_templates`, while the creation scope has the singular `template`.